**If I switch off `deletion_protection` and remove the Anthropic resource in the same change, does one `terraform apply` finish the job?**

No, plan on two runs. With the Anthropic Terraform provider (beta), destroying or replacing a protected resource fails until a separate apply has turned protection off. The order is:

1. Turn `deletion_protection` off on the resource and apply only that change.
2. Run the destroy, or apply the change that replaces the resource.

Protection is on by default, so you can hit this on a resource where you never set the argument. Not every resource type has it, though, so check the type's page on the Terraform Registry instead of assuming a guard exists. Review the plan before either step.